**Typed settings for automatic approvals and write limits**

Kofi writes an internal launcher that builds each agent's configuration in TypeScript. The compiler rejected the fields for automatic permission handling and for keeping writes inside the project, so he cast the object to `any` and lost type checking on the whole thing.

An upgrade of the Claude Agent SDK for TypeScript removes the need for that cast. Version 0.3.312 added four fields to the `Settings` type:

- `autoMode`
- `skipAutoPermissionPrompt`
- `useAutoModeDuringPlan`
- `permissions.disableAutoMode`

Version 0.3.314 then added `permissions.blockWritesOutsideWorkingDirectories` to the same type.

The nesting differs among them. The first three sit at the top level of `Settings`, while `disableAutoMode` and `blockWritesOutsideWorkingDirectories` sit under `permissions`. To have all five in the type, Kofi needs version 0.3.314 or later; on 0.3.312 the write-blocking field is not yet there.